**Code review: sandbox paths in a Claude Code project settings file**

A pull request adds this to `.claude/settings.json`, intending to let sandboxed commands write to the project's `output` folder:

```json
{
  "sandbox": {
    "filesystem": {
      "allowWrite": ["/output", "~/.kube", "~/.kube/"]
    }
  }
}
```

**Comment 1: `/output` points to the wrong place.** In `sandbox.filesystem` lists, a leading `/` is absolute from the filesystem root, and `//` is also accepted for absolute paths. The author seems to be using the syntax of Read and Edit permission rules, where `/path` is project-relative and `//path` is absolute. Write `./output`, which in this file resolves to `<project-root>/output`. In user settings, `./` or no prefix is relative to `~/.claude` instead. `~/` refers to the home directory, and `credentials.files` follows the same prefix rules.

**Comment 2: duplicate entry.** Claude Code strips a trailing slash from a directory path in these lists, so `~/.kube` and `~/.kube/` match one directory. Keep one.

**Comment 3: look at the permission rules too.** Claude Code adds them to the sandbox lists. `Edit` allow rules join `allowWrite`, `Edit` deny rules join `denyWrite`, `Read` deny rules join `denyRead`, and `WebFetch(domain:...)` allow and deny rules join the `network` domain lists.

**A correct block for comparison.** This one opens a build directory and the kubeconfig for writing and hides the PostgreSQL password file. Its `/tmp/build` is meant to be absolute:

```json
{
  "sandbox": {
    "filesystem": {
      "allowWrite": ["/tmp/build", "~/.kube"],
      "denyRead": ["~/.pgpass"]
    }
  }
}
```